**Q: After Claude Code group assignments change, can I tell from the Compliance API record which group got which settings profile, and in what order?**

Yes, when the record includes its optional `ranked` array. The activity `org_claude_code_managed_settings_assignments_updated`, returned by `GET /v1/compliance/activities`, is recorded when the list mapping user groups to Claude Code managed-settings profiles is replaced. `ranked` holds the new list in rank order.

Every entry has two strings: `group_id`, the user group's tagged ID (`rbac_group_...`), and `profile_id`, the settings profile's tagged ID (`cmsp_...`). In this shortened example, the position of each entry gives its rank order:

```json
{
  "type": "org_claude_code_managed_settings_assignments_updated",
  "ranked": [
    {"group_id": "rbac_group_...", "profile_id": "cmsp_..."},
    {"group_id": "rbac_group_...", "profile_id": "cmsp_..."}
  ]
}
```